**`issuer_url` on an EKS federation issuer**

The `issuer_url` field identifies which Amazon EKS cluster a federation issuer represents in Workload Identity Federation for the Claude API. Its value has to be an exact match for the `iss` claim in the pod's projected service-account token, for example `https://oidc.eks.us-west-2.amazonaws.com/id/6FA42E7BFDE8549CB...`. Each EKS cluster has a unique OIDC issuer, so register a separate federation issuer for every cluster.